**Showing users your own explanation for a refused message**

To tell a Claude Desktop on 3P user why a message was refused, write an explanation shorter than 1,000 characters in the `error.message` of your LLM gateway's `400` response; anything longer gets truncated on screen. With `dlp_request_denied` in `error.details.error_code`, both the Claude tab and the Code tab present that explanation as plain text on a card titled **Blocked by your organization’s policy**.